A logistics app asks Claude to plan delivery routes and shows a line about the current step of its reasoning. The developer wrote a watchdog that cancels and retries the request when that line stops changing. Now some healthy requests get cancelled midway.

The line comes from thinking titles, the beta Messages API status lines requested with `thinking.display` set to `"titles"`, the header `thinking-display-titles-2026-12-01`, and streaming. Titles can stop arriving before the reasoning is finished, so a quiet stretch is no evidence that the request has stalled. The watchdog should not use the gap between titles as its signal.

Dispatchers may still want to see movement during such a pause. For that, the developer can add an estimated token count to the same stream and display it alongside the latest title.